Having edited his settings file, Yusuf, a game developer, wants proof that his coding assistant is really using the studio's Google Cloud project.

To verify Claude Code's connection to Claude Models on Google Cloud (Anthropic managed), he runs `claude` and then types `/status` at the Claude Code prompt. Three lines matter. The `API provider` line should contain `on Google Cloud`, and the `GCP project` and `Workspace ID` lines should match the IDs he saved in `~/.claude/settings.json`.

Next he sends a short prompt such as `Hello, Claude`. A reply confirms that his credentials and IAM role, the permission granted on the project, are working. One caveat applies: if `GOOGLE_APPLICATION_CREDENTIALS` is set, Claude Code uses the file it names and ignores his sign-in even though a reply arrives. A login request, another provider or a missing provider line means he should recheck his variables and version first.